**Q: The EFS signup mentions "separating traffic." Separate it how, and by when?**

Both the method and the deadline depend on your use type. For **Internal use**, where only your own team uses Claude, you separate traffic with workspaces and have 2 weeks to do it. For **Customer use**, where people outside your business use your product or service, you separate traffic with user profiles, and this must be done before you serve customers.

These are program requirements of Enterprise Frontier Safeguards (EFS), which is in beta. The Verification Portal can ask you to confirm that your company will meet them before you accept the terms. Your Anthropic account team or Anthropic support can explain what a requirement covers.